The sample prompt in Anthropic's Python effort sweep is an architecture question with a word limit. A sweep sends one prompt at every effort level, the Claude API setting for tokens spent on a response. This prompt is meant to be replaced with real requests from your own app, and Claude's answers should be read together with the token and time figures.

```python
prompt = (
    "A team of 6 engineers runs a monolith with 40 deploys a "
    "week. Should they split it into microservices? Give a "
    "recommendation in under 200 words."
)
```